`CLAUDE_GATEWAY_LOG_LEVEL` is the environment variable that controls how much the Claude apps gateway records in its operational log, the human-readable `[gateway]`-prefixed lines for boot, warnings, and upstream errors. It accepts four values: `debug`, `info`, `warn`, and `error`. When it is unset, the gateway uses `info`.

```bash
export CLAUDE_GATEWAY_LOG_LEVEL=warn
```

The variable does not filter audit events, the single-line JSON records of security-relevant events. The gateway emits those at every level.